# Glossary: tokens and IDs in a Linked billing back end

These terms belong to Linked billing, the Claude Platform OAuth feature (beta) that bills Claude API requests to a customer's Claude organization.

**Federation JWT.** A token from your identity provider that your back end sends to federation for Claude API access as your operator service account. It must carry the audience of your federation rule, and a rule with a blank audience expects `https://api.anthropic.com`. The SDK and CLI read it from the file named in `ANTHROPIC_IDENTITY_TOKEN_FILE`.

**Client assertion.** A JWT from your identity provider that goes to `auth.claude.com`, for example in the code exchange. It must have exactly one audience, the app's Expected audience. It lives in the file named in `CLIENT_ASSERTION_FILE`.

**Expected audience.** A value on the app's **Client authentication** tab. When the federation rule's audience is blank, this value usually differs from what federation expects, and you request a separate JWT for each audience.

**Connection ID.** The `connection_id` that the code exchange returns, identifying the link between a customer's organization and one of your user profiles. The **Linked customers** list on the app's **Overview** tab in the Claude Console displays it beside the customer, so you can compare it with the value you saved.

**`billing:attribution`.** A scope of the customer's approval. If a timeout loses the exchange response, the customer is linked, and this was the only scope you requested, a repeat approval with the same scope returns the same connection ID and a new access token.

**`offline_access`.** The scope that adds a refresh token. If you requested it too and the response was lost, approving the same scopes again returns `invalid_grant`. You follow the procedure for linking a customer again instead: unlink them, and have them link anew.